**Giving a running agent context that carries into later turns**

Suppose an agent in a Claude Managed Agents session needs information with system-level standing, effective in the current turn and in all the turns that follow. The beta product provides a dedicated event for that privileged context, separate from the `user.*` events that start and steer a session. Its type is `system.message`. The condition is model support: the agent has to run on a model that accepts system messages in the middle of a conversation.